Auditing an entire codebase, with every finding checked again by a second group of agents, is more than a few subagents (Claude Code's isolated workers) can comfortably cover. For jobs at that scale, or whenever results need cross-checking, Claude can write a script that launches many subagents in the background and delivers one combined result. Claude Code calls this a dynamic workflow.